The `zoom-apps-sdk` skill in the Zoom plugin (anthropics/knowledge-work-plugins) claims that 90% of Zoom Apps issues have one of three causes. The first is the domain allowlist, the Zoom Marketplace list of domains an app may load. The second is the global variable conflict over the name `zoomSdk`. The third is missing capabilities, meaning ones not listed in the SDK's `config()` call. The skill makes this claim when pointing readers to `troubleshooting/common-issues.md`.